**Do I need to set up a workspace before my team starts using Claude Code?**

*We're rolling out Claude Code next week with Claude Console accounts, and I want its traffic kept away from our production API usage. What should I create?*

Nothing. The first time a member of your organization signs in to Claude Code with their Claude Console account, Anthropic automatically creates a workspace named Claude Code and adds that member. Everyone who signs in later is added the same way.

That workspace provides the separation you want: it isolates Claude Code's API keys, usage and rate limits from your other workloads. Claude Code mints a per-user key there at sign-in, and you cannot create keys in it manually from the Console.